A newly promoted team lead at an education startup understands what the three colors on the weekly report mean, but not the moment at which to switch from one to another. The stakeholder-update skill in Anthropic's product-management plugin gives a trigger for each move among Green (On Track), Yellow (At Risk) and Red (Off Track). Move to Yellow at the first sign of risk, not once it is certain that things are bad. Move to Red after exhausting one's own options, when escalation is needed. Move back to Green only when the risk is genuinely resolved, not merely paused. The skill also says to document what changed with every status change, in the form "Moved to Yellow because [reason]". A problem that has only gone quiet for a week does not justify a return to Green.